`Release verification failed for Claude Code` is fixed by running `claude update` or `claude install` again. `Auto-update failed · Run claude doctor`, shown in red in the Claude Code session footer, is fixed by running `claude update` from the shell. For `The connection dropped while downloading the update` or `Download timed out: exceeded the total deadline`, run the update again or set your proxy.